**Letting the whole company open a holiday calendar**

Priya runs office operations at an architecture firm on the Claude Team plan. She asked Claude for a doc listing the year's office closures, and she is tired of adding new hires to it one by one.

That doc is an artifact: work that Claude builds beside a conversation, with its own page and link. On Team and Enterprise plans, she can click Share at the top right of the artifact and share it with everyone in her organization. Anyone at the firm can then open it, including people she never sent the link to, so she should read through its contents before doing this.

Her half-finished plan for rearranging the desks calls for different handling. Only three studio leads should see it for now, so she shares that artifact with just those three people.